**I'm writing my own MCP extension and it needs a few metadata keys. Should they go under `io.modelcontextprotocol/` like the built-in ones?**

No. Under the Model Context Protocol (MCP) specification 2026-07-28, official extensions define their additional `_meta` keys under the `io.modelcontextprotocol/` prefix, while third-party extensions use their own vendor prefix. `_meta` is the field where clients and servers attach extra metadata, and any prefix whose second label is `modelcontextprotocol` or `mcp` is reserved for MCP use.

Pick a prefix for your organization, which SHOULD use reverse DNS notation, such as `com.example/`. For official and third-party extensions alike, the keys are specified in the extension's documentation, so describe your keys in the documentation for your extension.